Sorting last month's logs by cost, the developer of a patent-background search tool finds that a handful of runaway browsing sessions on Claude Fable 5 dwarf the rest, even though the questions were routine.

An orchestrator design, in which one model delegates to a worker model, addresses this long cost tail. Anthropic compared a Claude Fable 5 orchestrator with one Claude Sonnet 5 worker against Claude Fable 5 alone on 10 selected BrowseComp problems. On average, delegation cost about half as much. At the 90th percentile it cost about a third: $12 USD versus $33 USD per run. The priciest delegated run came to $42 USD, while the priciest solo run came to $84 USD and also gave a wrong answer. Delegated figures carry a band of about 20%.

When trialing this setup, the developer should record the 90th-percentile and maximum cost alongside the average.